Planning a self-service portal for a chain of car washes, a developer sketches four buttons: add a repository for Claude, add a plugin, save a credential, and save a domain. A colleague mentions that the organization uses customer-managed encryption keys (CMEK).

That detail changes the plan. The portal would edit Bundles through the Claude Tag API, a beta for Claude Enterprise organizations only. A Bundle holds instructions, repositories, plugins, credentials, and domain entries. An organization that uses CMEK can't add repositories or plugins through this API, and it can't add or update credentials or domain entries.

Each of the four buttons would therefore get a `400` with `cmek_operation_unsupported` or `cmek_not_ruled_out` in `error.details.error_code`. Before building them, the developer asks the Anthropic account team what the organization can change.